The Sales/BD (business development) tear sheet reference in the S&P Global plugin attaches an "Immediately write" instruction to each of its three queries. Claude is told to save Query 1 (company profile and financials) to `/tmp/tear-sheet/company-profile.txt`, with the raw financials going to `/tmp/tear-sheet/financials.csv`. Query 2 (strategy and earnings) is written to `/tmp/tear-sheet/earnings.txt`, and Query 3 (relationships and news) to `/tmp/tear-sheet/relationships.txt`. Three queries therefore produce four files, because the first query's output is split in two.